**Q: I administer Claude Code for our org and plan to push an `Authorization` header through `ANTHROPIC_CUSTOM_HEADERS` in server-managed settings. It's just a header, so it applies silently, correct?**

No. Claude Code gives some custom headers special treatment. `ANTHROPIC_CUSTOM_HEADERS` adds `Name: Value` headers to requests, and when its value sets a credential, org or tenant, routing, or API-behavior header, it counts as a setting that needs approval if server-managed settings deliver it. `Authorization` and `Host` are both examples of such headers, so your rollout falls under that approval requirement.

The handling differs when the same kind of value comes from project settings (`.claude/settings.json`) or local settings (`.claude/settings.local.json`). There it follows Claude Code's rules for when `env` values apply.